A deputy general counsel is drafting a memo for the board and would like to lift the timeline's importance rankings and privilege markings straight into it, trusting them as final.

The working chronology template in the chronology skill, part of the litigation-legal plugin in Anthropic's claude-for-legal repository, says at the top that they are not final. Its significance tags (🔴 Key, 🟡 Relevant, ⚪ Background) and its privilege flags (🔒) are first-pass reads. They require `[SME VERIFY]`, the skill's marker for points needing counsel's judgment, before use in any external work product. The template names the kinds it means: briefs, a statement of facts, a board memo, or an outside counsel deliverable.

This fits the plugin's stance that every output is a draft for attorney review. Since a board memo is on the list, she or another lawyer should check the tags and flags before any of them go in.